**Worked example: one suspect server**

Suppose an alert flags a server at a company that has followed the advice in Michael Moore's Anthropic article "Seven security projects for defenders to start now" (December 18, 2026).

**Identify.** Responders consult the evergreen estate map, Moore's term for a complete, current record of anything an attacker could target, enter through or use for lateral movement. It spans servers, workstations, network devices and operational technology (OT) devices; for OT, Moore suggests starting from the asset inventory guidance of CISA and its partners. The server's entry states what it is, its owner, its function, the data it holds and its connections.

**Contain.** Design choices already limit the blast radius, meaning how far the intruder can reach. As Anthropic recommends, each request between services is authenticated and authorized as if it came from the internet. Workload identity isolates services, with network segmentation as a backstop. Egress is denied by default, leaving the server few places to send data. Deployed agents have their own identities, narrow permissions and a sandbox.

**Recover.** The team captures the evidence it needs, then replaces the server instead of cleaning it, which is possible because the infrastructure is defined in code and built from known-good images. Short-lived credentials with automated rotation are rotated quickly, while signing keys, CA roots and third-party-held secrets follow separate plans. Tested emergency switches can cut off a vendor's access, disable a feature or run a service in degraded mode.

**Review.** If an unpatched flaw was the way in, Moore's first step for shortening patch timelines applies: trace the last 20 critical vulnerabilities from disclosure to verified fix in production, separating working hours from days waiting for an owner, approval, test environment or maintenance window.